**Writing the tool call yourself for an untrusted file**

Writing the tool call yourself is one of two ways to deliver an untrusted file, such as an `AGENTS.md` that other people can edit, to Claude when it loads or changes. After the next user message in the Claude API conversation, the application appends an `assistant` message with a `tool_use` block, then a `user` message whose `tool_result` block holds the file's text. The other way is to tell Claude to read the file with a tool, without including the text in that request to read it.